Ending Anthropic's access to an Enterprise Frontier Safeguards (EFS) bucket and erasing the data in it are separate actions. The first is done by reading "Stop using your bucket" and then deleting the CloudFormation stack. The second falls to the customer, since retained data stays put until they delete it, alongside the surviving S3 bucket, bucket policy, lifecycle rules and KMS key. In the template, the key and the bucket each carry the settings `DeletionPolicy: RetainExceptOnCreate` and `UpdateReplacePolicy: Retain`.